**Q: How long is the Orientation in Claude 101, and what am I supposed to get out of it?**

Plan on about 5 minutes. The Orientation lesson of Claude 101, the Claude Academy course on Anthropic's AI assistant Claude, includes a 3-minute welcome video from Anthropic's education team titled "Welcome to Claude 101."

The lesson has two goals. By the end, you should be able to explain how the course can help you do more with Claude, and you should be able to set a goal for what you want to do with Claude. The lesson that follows Orientation shows what Claude is and what it means to collaborate with it.